**Label text that must fit the jar**

A small-batch jam maker's tool writes label copy, and first drafts often run too long or drop the flavor name. The developer currently resubmits failures in a hand-written loop that once ran all night.

A workflow in Claude Managed Agents (beta) can hold that loop itself. A workflow is a program that the session's agent writes to run other agents, and it can divide its work into named stages called phases. Inside a phase, the program can repeat work and choose its next step from what an agent returned. It can have a draft revised until a review passes or until a set number of rounds is used up.

The developer describes both exits to the agent:

```text
Have each label reviewed and revised until it passes. Stop after three rounds.
```

A label that passes moves on, and one that doesn't stops at the limit.